**Q: Which `cdk` commands will I use day to day with the long-horizon coding agent demo's infrastructure, and is any of them dangerous?**

Five AWS CDK commands are listed as useful in the infrastructure README of anthropics/riv2025-long-horizon-coding-agent-demo, the archived re:Invent 2025 demo:

```bash
cdk list
cdk synth
cdk diff
cdk deploy
cdk destroy
```

`cdk list` lists all stacks. `cdk synth` shows the synthesized CloudFormation template. `cdk diff` compares the deployed stack with the current state, which makes it the way to preview changes. `cdk deploy` deploys the stack. The one to handle carefully is `cdk destroy`: it destroys the stack, and the README attaches an explicit warning that it deletes resources.